To pick out the primary thread when listing the threads of a Claude Managed Agents (beta) session, look for the entry whose `parent_thread_id` is null. A non-null `workflow_run_id` marks an entry that belongs to a dynamic workflow run. Whether a thread is `running`, `idle`, `rescheduling` or `terminated` is read from `status`. These fields sit beside `id`, `agent` and `archived_at`, plus `stats` and `usage`, which are optional, on the object named `SessionThread`.